"Welcome to AI Fluency for builders", the first lesson of Claude Academy's "AI Fluency for builders" course, has three learning goals. By the end, a learner can define AI Fluency and explain how it applies to their role as a builder (a product person, designer or maker). They can also build a reusable brief that gives AI their values, constraints and context. Finally, they can decide if, when and where to delegate to AI in the builder process.